Before letting an AI agent into his inbox, a real-estate broker named Viktor asks a blunt question: has anyone deliberately tried to make this thing misbehave?

Anthropic reports that it did so with Claude Duet, its agent that can read an inbox, draft replies and book things. Red teams, meaning testers who act as adversaries, checked three failures: whether Claude Duet would leak information, act without approval, or follow malicious prompts.

Anthropic also built a threat model of the whole system, across the repositories and trust boundaries it touches. For features that handle credentials, such as passwords and sign-in tokens, the practice is ongoing. Each new credential feature is red-teamed on an isolated rig before it ships to anyone.